**What should go in `allowed_hosts` so that a web tool entry of `docs.example.com` is accepted? Claude Managed Agents, cloud environment, `limited` networking.**

Use either `["docs.example.com"]` or `["*.example.com"]`. The parent domain alone, `["example.com"]`, does not work.

The environment's `allowed_hosts` list matches literally: each entry stands for one exact host, and only an entry that starts with `*.` goes beyond that. The domain lists on the `web_search` and `web_fetch` tools follow a different rule, where an entry also covers its subdomains. People tend to carry the tool rule over to the environment and get caught.

The mismatch matters because an enabled web tool's `allowed_domains` entry that isn't within `allowed_hosts` makes session creation fail with a 400 error.